**Create and Delete Tools Compared: Phished in Claude**

The Phished connector for Claude acts on a Phished tenant (a user's own Phished environment) through tools whose names state an action and an object. Many object types appear in Phished's listing with both a create tool and a delete tool. The table sets these side by side for people, organizational structure and configuration.

| Object | Create tool | Delete tool |
|---|---|---|
| Administrator | `create-administrator` | `delete-administrator` |
| Recipient | `create-recipient` | `delete-recipient`, `delete-recipient-by-email` |
| Department | `create-department` | `delete-department` |
| Location | `create-location` | `delete-location` |
| SMTP profile | `create-smtp-profile` | `delete-smtp-profile` |
| Allow/block list entry | `create-allow-block-list-entry` | `delete-allow-block-list-entry` |

Recipients stand out in the table because two removal tools are listed for them, one of which carries the suffix `-by-email`.

Some create tools fall outside these pairs. Among the tools for organizational structure, `create-target-list` adds a target list. Among the configuration tools, `create-domain` adds a domain and `create-sso-configuration` adds an SSO configuration, completing a set of four with `create-smtp-profile` and `create-allow-block-list-entry`.

The delete tools also reach beyond people and configuration. Content can be removed with `delete-button-response`, `delete-email-branding-template` and `delete-landing-page`, and an activation report can be removed with `delete-activation-report`.